Kai is a cybersecurity startup based in North America, profiled in a Claude Platform case study on claude.com. Its product is an AI-native platform for autonomous defense. Claude serves as the platform's analysis layer, and with it the platform autonomously investigates, triages, and remediates security findings across application security, enterprise and infrastructure. Kai routes that analysis across Claude Sonnet and Opus models.